Whether someone edits a domain entry or changes the hosts of a credential in a Claude Tag Bundle, the rule event that reaches the Activity Feed has the same shape. It has fields for the hosts, ports and methods, flags for lists that were cut, a count of path patterns and the rule's action. Their names, on both `ccr_agent_proxy_rule_created` and `ccr_agent_proxy_rule_updated`, are `hosts`, `ports`, `methods`, `hosts_truncated`, `ports_truncated`, `path_pattern_count` and `action`. Neither kind of rule event holds a secret or path text. The Claude Tag API is in beta, and a Claude Enterprise organization is needed to use it.